# How Zoom Phone scope names are built in the Zoom plugin's reference

The Zoom plugin, kept at `partner-built/zoom-plugin` in the GitHub repository anthropics/knowledge-work-plugins, is a Claude plugin for planning, building and debugging Zoom integrations. Its OAuth skill includes a reference file, `granular-scopes.md`, that pairs Zoom API endpoints with granular OAuth scopes. A granular scope is a permission string tied to a particular action on a particular resource. The file cites developers.zoom.us/docs/integrations/oauth-scopes-granular as its origin.

Zoom Phone scopes take the shape `phone:<action>:<resource>`, optionally followed by `:admin` or `:master`. The Audio Library group shows the pattern clearly. Getting one audio item maps to `phone:read:audio`, listing audio items to `phone:read:list_audios`, updating an item to `phone:update:audio`, and deleting one to `phone:delete:audio`.

Every Audio Library endpoint appears in three variants: with no suffix, with `:admin` and with `:master`. For getting an audio item, the set is:

```
phone:read:audio
phone:read:audio:admin
phone:read:audio:master
```

Four neighboring groups differ on this point. The Auto Receptionists, Billing Account, Blocked List and Call Handling endpoints carry only the `:admin` and `:master` forms, with no unsuffixed scope listed.

Billing Account is the smallest of those four groups and contains only read operations. Getting billing account details uses `phone:read:billing_account:admin` or `phone:read:billing_account:master`. Listing billing accounts uses `phone:read:list_billing_accounts:admin` or `phone:read:list_billing_accounts:master`. The reference gives no write, update or delete scope in that group.